Forty funding rounds closed across a corporate development manager's watched sectors this week, and he wants to know which ones deserve his team's attention on Monday.

S&P Global's funding-digest skill, which builds a one-slide PowerPoint of recent deals from Capital IQ data, gives Claude six tests for flagging a round as "Notable":

- The round is $100M or more.
- It is a down round, where the pricing trend is down.
- It creates a new unicorn, with post-money valuation crossing $1B.
- It is a significant valuation jump, with post-money at least 2x the last known valuation.
- The company is a repeat raiser, raising again within 6 months.
- The investor syndicate is unusually large.

Size is therefore only one route to the flag. A $30M round priced below the company's previous valuation would also be marked for him. The skill has Claude do this analysis before designing the slide.